# Briefing for Integrators: Roles, Error Codes and Owner Setup in the Beta Connectors API

**Seeing what roles grant.** The Claude Platform's beta Organization API answers the question of role grants one Connector at a time. List Connector RBAC Roles, at `GET /v1/organizations/connectors/{connector_id}/rbac_roles`, shows what every RBAC (role-based access control) Role in the organization grants for the Connector named in the path.

**Recognizing errors.** Four codes exist, and all arrive with HTTP status 400: `too_many_connectors`, `connector_unavailable`, `connector_requires_setup` and `connector_previously_removed`. Their details objects, in the same order, are `BetaTooManyConnectorsErrorDetails`, `BetaConnectorUnavailableErrorDetails`, `BetaConnectorRequiresSetupErrorDetails` and `BetaConnectorPreviouslyRemovedErrorDetails`. Each holds an `error_code` that matches its error.

**Escalating setup.** Some connectors need input that only claude.ai's settings can take, which rules out enabling them through the API. The error for this case is `connector_requires_setup`, and its details add a `setup` field naming the missing input:

```json
{"error_code": "connector_requires_setup", "setup": "oauth_client"}
```

In this example the connector needs the organization's own OAuth client. Two other values concern URLs: `url_choice` asks for a choice of URL, and `organization_url` for one specific to the organization. Two concern the owner directly: `owner_account` calls for a signed-in owner's account, and `publisher_confirmation` for an owner's confirmation of an unverified publisher. The last, `install_settings`, covers a choice of sign-in method or other install settings.

**Planning for change.** The list of `setup` values may grow. An unfamiliar value carries the same meaning as a known one: an owner must enable the connector in claude.ai. When an owner does so, the Connector Request, the request that members are waiting on, is approved.